**Seat reissuing in the Claude Enterprise seat migration**

Seat reissuing is not required when Anthropic migrates a Claude Enterprise org from Standard and Premium seats to Claude Enterprise seats. The seats convert in place. Admins do not have to re-send invites, and they do not have to remove seats manually and add them back. Verifying seat counts and assignments after the conversion is still recommended.